**I'm editing in Claude Docs and pressing Enter on a mention of another doc doesn't open it. What am I missing?**

Return (Enter on Windows) on its own doesn't open a mention there. Move the cursor onto the mention with the arrow keys so that it's selected, then press Option+Return on Mac or Alt+Enter on Windows. This works for a mention of another doc and for a mention of a doc tab, which is one of the tabs inside a doc.

A doc you can only view is the exception. In that kind of doc, Tab moves to the mention, and Return opens it.